Three patent-search scripts at an engineering firm were written a year or so apart, each against a different top-tier Claude model, and none of them runs any more. The developer expects to research three separate upgrade paths.

One path serves all three. Anthropic recommends `claude-opus-4-8` for each of these retired Opus models:

| Model | ID | Deprecated | Retired |
| --- | --- | --- | --- |
| Claude Opus 3 | `claude-3-opus-20240229` | June 30, 2025 | January 5, 2026 |
| Claude Opus 4 | `claude-opus-4-20250514` | April 14, 2026 | June 15, 2026 |
| Claude Opus 4.1 | `claude-opus-4-1-20250805` | June 5, 2026 | August 5, 2026 |

Requests to a retired model fail, and on the Claude API the Messages API returns a 404 `not_found_error`. The developer can set `claude-opus-4-8` in one shared setting and test each script against it. These dates apply to Anthropic-operated platforms. Partner-operated ones such as Amazon Bedrock set their own.